Eight good cards beat 20 of which 5 are wrong: that reasoning is why Claude is instructed to produce a smaller deck, not invented content, in a legal area it doesn't know well. A related instruction covers unsourced cards, where any rule Claude isn't fully sure of gets marked `[VERIFY: rule — confirm against source]`. When the student supplies an outline, notes or casebook excerpt, question and answer come straight from it. Together these make up the confidence discipline of the law-student flashcards skill in anthropics/claude-for-legal.